**Worked example: one customer traced through a review-reputation report**

Dana R. is a customer of Okonkwo Mechanical, the sample business in the example report of the review-reputation skill from the small-business plugin in Anthropic's knowledge-work-plugins repository. She appears in four places in that report.

*In the themes.* Her one-star Google review of Jul 12 is quoted under parts waits with no updates: "Waited nine days for a part and had to call three times to get an update."

*In the replies.* The skill drafts an answer that includes the sentence "We've changed how we order parts so this doesn't repeat." The owner, Ray Okonkwo, edits it before approving. The vague wording becomes "we now order the part before the tech leaves," because that is what actually changed, and the correction is recorded in the voice profile notes.

*Among the quiet customers.* Dana's normal gap between jobs is 3 months, her current gap is 7 months, and her lifetime spend is USD 9,140. The report puts her first regardless of value: she said what was wrong and then stopped, a combination it treats as the clearest churn signal in the data. For the win-back the skill advises: "For Dana I'd suggest the call rather than an email. She spent USD 9,000 with you and just left a one-star — an email reads as a mailing list." Ray chooses the call.

*In the week's actions.* The report ends with three concrete tasks, each resting on its own evidence. The first is to call Dana, who is the highest-value quiet customer and whose review is dragging the Google average. The second, ordering parts before the tech leaves, rests on eleven signals across three sources. The third, confirming every job the day before, rests on six scheduling signals.